**Displaying a "grading" state for rubric-graded sessions**

In an outcome-oriented Claude Managed Agents session, work is graded against a rubric in an iterate loop that begins with `user.define_outcome`. A progress view may want to show when the grader is active. The session supplies one event for the beginning of an evaluation, one for an evaluation in progress and one for its finish. Their types are `span.outcome_evaluation_start`, `span.outcome_evaluation_ongoing` and `span.outcome_evaluation_end`.